**Q: Came across voyage-context-4 in a config file. I assumed "context" just meant a bigger input window on a normal embedding model. Right?**

The name refers to a different kind of model. `voyage-context-4` is one of Voyage AI's contextualized chunk embedding models. A chunk is a piece of a longer document, and these models produce a vector at the chunk level that captures the context of the full document. You don't have to augment chunks with metadata by hand to get that context.

They also have their own method. Call them with `contextualized_embed()` instead of `embed()`. `voyage-context-4` is optimized for general-purpose and multilingual retrieval quality, and `voyage-context-3` is its previous generation, called the same way. Their 120,000-token limit holds only when `enable_auto_chunking` is `true`; otherwise all inputs together can't exceed 32,000 tokens.